**Q: I've used `scc` for years and know it prints schedule and dollar estimates. I gather `modernize-assess` runs it but deliberately disregards those lines. Correct?**

That's correct. The inventory step of Single-system mode in `modernize-assess`, from Anthropic's code-modernization plugin for Claude Code, runs two commands, where `$system` is the system's name. The second lists the most complex files:

```
scc legacy/$system
scc --by-file -s complexity legacy/$system | head -25
```

Claude is told to use scc's COCOMO figure only as a relative scale index, and to ignore the "Estimated Schedule Effort" and dollar lines. According to the command, those lines project a human-team timeline and budget, which are invalid for agentic modernization.